**Q: Surely `--limit` is how you ask the `ant` CLI for only the first few items of a list, same as everywhere else?**

Not in this tool. On Anthropic's `ant` CLI, `--limit` sets only the server page size, meaning how many items each page of the Claude API response holds. List endpoints paginate automatically, so `ant` keeps fetching further pages, and a small `--limit` puts no bound on the total you receive.

The flag that caps the total is `--max-items N`. To get at most 25 results from a list command, add `--max-items 25`. Think of `--limit` as the size of each batch and `--max-items` as the point where the CLI stops.